**Can I get Claude to fact-check its own draft against my documents, in the same prompt?**

Yes. Tell Claude to review its response after generating it, find a supporting quote for each claim, and retract any claim it can't support. A press-release prompt shows the pattern, with `{{DOCUMENTS}}` as the placeholder for your material:

```text
Draft a press release for our new cybersecurity product, AcmeSecurity Pro, using only information from these product briefs and market reports.
<documents>
{{DOCUMENTS}}
</documents>

After drafting, review each claim in your press release. For each claim, find a direct quote from the documents that supports it. If you can't find a supporting quote for a claim, remove that claim from the press release and mark where it was removed with empty [] brackets.
```

The prompt restricts drafting to the supplied documents and then adds the verification pass. Empty [] brackets show you where unsupported claims were cut.